A legal technologist keeps her contract-review skills in a GitHub repository and wonders what information colleagues will be searching when they look through it. The registry-browser skill in the Legal Builder Hub plugin, from Anthropic's claude-for-legal repository, builds an index of every watched registry, and the method depends on the registry's type.

For a watched GitHub repo, the skill tells Claude to fetch the `skills/` directory listing and the frontmatter of each `SKILL.md`. Frontmatter is the header block at the top of the file, and the fields taken from it are the name and the description. For a marketplace-style registry, Claude is told to fetch the registry's index instead. Searches match against names and descriptions, so those two fields in her files determine what keyword queries will find.